To a human reader, today's prompt in a beekeeping-supply shop assistant looks the same as the one sent a moment earlier, yet the call is slower and pricier. Similar is not enough for Claude prompt caching. Its latency and cost savings apply only when the beginning of the prompt is byte-for-byte identical to a recent request.

Once that match breaks, a developer without cache diagnostics gets a single signal: `usage.cache_read_input_tokens` drops to zero. The number shows that nothing was read from the cache, and it gives no indication of what changed.

Cache diagnostics supplies the missing explanation. The shop's code includes a `diagnostics` object on every request, with `previous_message_id` set to `null` on the first turn and to the previous response's `id` afterwards. The API then reports where the two requests diverged. The feature is stable on the Claude API and Claude Models on Google Cloud (Anthropic managed), for supported models including `claude-sonnet-5`.